A designer on a small product team maintains a desktop app with a dropdown where users choose the style of the agent's responses. The options are hard-coded, so a custom style that a teammate adds never shows up in the menu.

She can fill the dropdown from the TypeScript Agent SDK instead. The `reloadOutputStyles()` method on the running query reloads Claude Code's output styles and returns a `SDKControlReloadOutputStylesResponse`:

```typescript
type SDKControlReloadOutputStylesResponse = {
  available_output_styles: string[];
};
```

`available_output_styles` is an array of names, and it covers both the built-in output styles and the custom ones available after the reload. Since the entries are plain strings, she can use them as menu labels:

```typescript
// q is the Query object that query() returned
const { available_output_styles } = await q.reloadOutputStyles();
console.log(available_output_styles);
```